A script that sends plant photos to the Claude API for identification crashes before any request goes out. The developer copied a file-loading line from an older project into his TypeScript file, and running it produces:

```
ReferenceError: __dirname is not defined
```

The cause is the module format. His project uses ES modules (ESM), where both `__dirname` and `__filename` are undefined, and using either one throws a `ReferenceError` at runtime. For that reason `path.join(__dirname, ...)` should never be written in an ESM `.ts` file, and switching to `__filename` fails as well.

When the photo sits in the directory from which the script is run, a bare relative path replaces the broken line:

```typescript
import fs from "fs";

const imageData = fs.readFileSync("./sample.png").toString("base64");
```

For paths relative to the script itself, the directory is derived from `import.meta.url`.